**The download for the Code w/ Claude 2026 Makers Station is just an empty starter template, right? You write everything from scratch?**

No. The project files, which come from a GitHub repo, contain three things: a full suite of pre-made projects for the M5Stack Cardputer, the dependencies, and a Claude Code skill. That means a participant has ready-made projects to flash onto the device before building anything original. The Makers Station instructions are short, and they point to the repo's full README for step-by-step details. Downloading the files is the first of those instructions, ahead of plugging in the Cardputer and opening Claude Code.